**Client Side and Supplier Side: Comparing Qonto MCP's Document Tools**

Qonto MCP is the connection behind the Qonto plugin in the Claude marketplace, which lets users manage their Qonto business finances from Claude by bringing their business account into it. Its listing names tools, the individual operations Claude can call, and several of them deal with business documents. They divide unevenly between clients and suppliers.

| Record | What the listing says Claude can do | Tools named in the listing |
|---|---|---|
| Clients | Manage | `create_client`, `get_client`, `delete_client` |
| Products | Manage | `create_product` |
| Quotes | Manage | `create_quote`, `delete_quote` |
| Client invoices | Issue and track | `create_client_invoice`, `get_client_invoice`, `change_client_invoice_status`, `delete_client_invoice` |
| Credit notes | Issue and track | `create_credit_note`, `get_credit_note` |
| Supplier invoices | Review pending ones | `change_supplier_invoice_status` |

On the client side, the listing describes a wide range of work once Qonto MCP is connected: maintaining clients, products, and quotes, and issuing and tracking invoices and credit notes. Client invoices alone have four named tools, whose names refer to creating, getting, changing the status of, and deleting an invoice.

The supplier side is described more narrowly. The listing says Claude can review pending supplier invoices, and `change_supplier_invoice_status` is the supplier-invoice counterpart, by name, to `change_client_invoice_status`.